AI Fluency for Scientists (beta), a Claude Academy course, includes a verification step for figures that Claude builds from data. Open the data file and check three values in the figure against the data they came from. The course warns that a first version may have faults, for example a wrong label, missing points or a control that does nothing. Tell Claude what you see and ask it to fix the problem.